Zero organizations, two organizations, a user filter, a classic project's ID, or a value that is not a valid project ID: each makes a by-project request for remote (cloud-run) sessions fail with a 400 `invalid_request_error` in the Claude Compliance API. A valid request names a single `organization_ids[]` value, sends no `user_ids[]`, and refers only to projects in the new projects experience. The filter governed by these rules is `project_ids[]` on `GET /v1/compliance/apps/sessions/remote`.